Before recommending an AI tool to the bakery where he keeps the books part-time, Dev made a list of what the shop uses: accounting software, an online payment service, a design tool for flyers and an office suite. He needed to check which of them the assistant could connect to.

Claude for Small Business, Anthropic's package of connectors and ready-to-run workflows, names seven tools: Intuit QuickBooks, PayPal, HubSpot, Canva, Docusign, Google Workspace, and Microsoft 365. Anthropic chose them as tools that small businesses already depend on.

If the bakery's accounting is in QuickBooks, its payments go through PayPal, its flyers are made in Canva and its documents live in Google Workspace or Microsoft 365, every item on Dev's list is covered. He would toggle the package on in Claude Cowork and connect each one.